Copying Claude's sandbox output onto local disk starts from the file IDs reported in the code execution tool result of a Messages API response. For each ID, look up the metadata to get the filename, fetch the content, and write it out under that name. The Files API handles both the lookup and the fetch. In this Python SDK loop, `client` is an `anthropic.Anthropic()` instance and `file_ids` holds the IDs already extracted:

```python
for file_id in file_ids:
    file_metadata = client.files.retrieve_metadata(file_id)
    file_content = client.files.download(file_id)
    file_content.write_to_file(file_metadata.filename)
    print(f"Downloaded: {file_metadata.filename}")
```